The environment picker in Claude Code on the web gained Personal and Organization sections on Team and Enterprise plans in release 2.1.277. Admins can now share a personal environment with the organization. On those same plans, an organization environment opens from the Code tab as a read-only summary, and editing is done under Admin settings → Cloud environments.